**Worked example: two failed replays, two different JSON records**

A developer tests an application on Claude Sonnet 5.5, a model with preserved thinking, where a `thinking` block is bound to the conversation that preceded it. She replays saved request bodies with `drop_block_probe.py`, a script that sends them to the first-party Claude API with the `thinking-binding-controls-2026-08-01` beta value. She adds `--json` to get a report for a colleague. Two requests fail.

*Failure one* is a 400 from the conversation check: an earlier message had been edited. The report does not contain the line that the server sent. The probe stores a reconstruction of that error's fixed form, made of three parts: the block path, the fixed clause and the first-changed-message diagnostic.

*Failure two* is an ordinary validation error on a malformed field. Its record is thinner, holding only the error type and the field path. The probe treats every error outside the conversation check's own 400s this way, because API validation messages can repeat values from the request. The complete wording was not lost: it printed on her terminal during the run, and she reads it there to fix the field.

Her colleague then asks which text changed in failure one. That answer comes from `prefix_diff.py`, which compares consecutive requests and prints attribution lines of this kind:

```text
system[0] changed at char 53: "... Be concise." -> "... Be concise. Current time: 2026-09-02T15:04:05Z."
```

Such lines quote conversation content, so she does not forward that output. She sends the probe's JSON, after searching it for part of her key or token.